The plugins README in the `anthropics/claude-code` repository gives three steps for using Claude Code plugins in a project. The first installs Claude Code globally:

```bash
npm install -g @anthropic-ai/claude-code
```

The repository's main README marks installation via npm as deprecated. The second step is to navigate to the project and run Claude Code:

```bash
claude
```

The third is to install plugins from marketplaces with the `/plugin` command, or to configure them in the project's `.claude/settings.json`.